Halfway through a multi-file rename that Claude was carrying out, Ibrahim restarted VS Code. When the editor came back, Claude picked up where it had stopped, before he had looked at the state of his files. He would prefer to be the one who says go.

This is default behavior in the Claude Code VS Code extension. If a reload interrupted Claude within the last hour, Claude continues the interrupted step. There are exceptions in which Claude waits for the user, for example when another Claude Code process has the same session open.

Ibrahim can change the default with one setting. He unchecks `continueAfterReload`, and from then on Claude waits for him after a reload, which gives him time to inspect the half-finished work before asking it to carry on.